A recipe-planning assistant swaps out its system prompt after the third tool call, and the change fails. The developer never configured anything that would lock the prompt.

The likely cause is a default in the tool runner, the beta SDK helper that drives Claude's tool-use loop. Where message threads are available, the runner uses one unless told otherwise. On a thread, the system prompt, the tools and the fixed parameters cannot be edited, so changing what the runner has already sent can fail.

Creating the runner without a thread lifts this limit. It addresses only one of two causes, however. On models with preserved thinking, editing the system prompt, the tools or an earlier message invalidates later thinking blocks and can bring a 400 error. On models that support mid-conversation system messages and tool changes, the developer can take over the message history and append a system message after the turn's tool results.